An endpoint administrator at a design studio wants idle workstations to go to sleep overnight to save power. Some designers have found an app setting that stops this, and asking them to leave it off hasn't worked.

In Claude Desktop on third-party (3P), that setting is **Keep computer awake** under **Settings > Desktop app**. While the app is open, it stops the device from going to sleep when idle, although closing a laptop's lid still puts it to sleep. The configuration key `keepAwakeEnabled` controls keep-awake for the organization: it either allows keep-awake, or blocks it and hides its toggles.

Blocking affects scheduled tasks, the prompts that users save with a schedule, because they need an awake device with the app open. A task that misses its time runs once after the device wakes or the app opens.